The tax-season-organizer skill in Anthropic's Small Business plugin states that PayPal and Stripe issue their own 1099-K forms. In its 1099-NEC candidates table, the skill flags any payee paid via PayPal or Stripe with a note that the platform may issue its own 1099-K. Its payment processor note adds that the accountant should confirm whether a 1099-NEC is also needed for contractors paid exclusively through those platforms.